**Can I just overwrite `runner.Params.Tools` halfway through a run in the Anthropic Go SDK tool runner?**

Avoid that. The tool runner, which loops between Claude and your tools, keeps its conversation on a message thread by default, and `runner.Params.Tools` cannot be changed between turns on a thread. Without a thread (when `DisableThread` is set), a change invalidates the prompt cache for the whole conversation.

Four runner methods change the model's tools and keep the cache: `AddTools`, `AddToolParams`, `RemoveTools` and `RemoveToolsByNames`. They leave `Params.Tools` untouched and tell the model about the change in a `role: "system"` message. Requests must include the `inline-tools-2026-09-15` beta, which the runner does not add for you.

```go
runner.AddTools(dbQueryTool)
runner.RemoveToolsByNames("db_query")
```